Wiping everything typed into Claude Code's input, rather than only the text back to the start of the line, became the job of `Ctrl+U` in release 2.1.111. Bringing that input back is done with `Ctrl+Y`. For forcing a full redraw of the screen in addition to clearing the prompt input, the shortcut from that version is `Ctrl+L`.